# Side by side: what Claude Opus 4.5 and Claude Opus 5.6 can take in

| Property | Claude Opus 4.5 | Claude Opus 5.6 |
|---|---|---|
| Context window | 200k tokens | 1M tokens, no beta header |
| Image long-edge limit | 1,568 pixels | 2,576 pixels |
| Visual token limit | 1,568 | 4,784 |
| Tokens for the same text | Baseline | Up to about 35 percent more |
| Tokens for a full-resolution image | Baseline | Can be about three times as many |

The context row also describes a move from Claude Opus 4.1. The four image and text rows hold for Claude Opus 4.6, 4.5 and 4.1 alike.

**Reading the image rows.** High-resolution image support on Claude Opus 5.6 is automatic. It has two consequences. A full-resolution image can consume far more tokens, so downsample it when the added detail serves no purpose. Code that rescales points or bounding boxes must also adopt the higher limits, because the lower ones can yield wrong coordinates.

**Reading the text row.** As an upper-end illustration, a document that counted as 100,000 tokens on Claude Opus 4.5 could count as roughly 135,000 on Claude Opus 5.6. The window is five times larger, yet each document may occupy more tokens in it.

**Two changes that have no number.** Claude Opus 5.6 supports the browser use tool, intended for tasks inside webpages. Applications gain it when they move from Claude Opus 4.7, 4.6, 4.5 or 4.1. Separately, code from Claude Opus 4.5 or 4.1 should pass each tool call's `input` (csharp, go: `Input`) through a standard JSON parser, as Claude Opus 5.6 might escape Unicode characters or forward slashes in a different way.